**User uploads of unpredictable length**

When users paste transcripts of any length into an application, the room left for Claude's output changes with every request. The Claude Messages API lets the application set a high `max_tokens` anyway, without an exact input size. Should the context window fill first, Claude stops and the API returns valid output bounded by that window. This works as is on Claude 4.5 and later models, and with the beta header `model-context-window-exceeded-2025-08-26` on earlier ones. Such a response carries the stop reason `model_context_window_exceeded`.